Token counts that climb by roughly 30% after a move from Claude Haiku 4.5, with no change to the prompts, have a known cause. Claude Haiku 5.5 splits text with a newer tokenizer, which yields more tokens for the same words. The increase matters near the 100K-token prompt threshold, above which Claude Haiku 5.5 charges its higher rates, so earlier counts should be measured again.